Sending `"headers": null`, `"state": null` or `"workspaces": null` isn't valid when changing a telemetry destination (an OpenTelemetry export target) in the Claude API. A single header value inside the `headers` map may be `null`, but the map as a whole may not. Besides those individual header values, the nullable positions are `display_name`, the `traces` object, and three of its settings: `endpoint_url`, `content_mode` and `max_content_bytes`. No other field of `POST /v1/organizations/telemetry_destinations/{destination_id}` takes `null`.